**Q: Who issues the credentials that clients present to a self-hosted Claude Managed Agents server? I figured Anthropic hands us those and keeps a copy.**

Anthropic issues none of the credentials that a self-hosted Claude Managed Agents server accepts, and it holds none of them. Every accepted credential has one of three origins:

1. You set or created it.
2. Your identity provider issued it.
3. The server generated it itself.

An example of the third kind is the token that the server hands a worker with each piece of work. A worker is a program that takes work from the server and runs the agent's shell and file tools in a sandbox.